**Matching a task to a role on a self-hosted Claude Managed Agents server**

Someone who only builds their own agents and runs sessions in existing environments needs limited access. They can list and read environments, and they see and change only the agents, skills, sessions, vaults, and memory stores that they created. That is the access of `developer` or `user`. Creating, changing, or deleting an environment, creating its keys, or working with resources that other callers made requires more. Those abilities belong to the `admin` role and the server API key.